Grace, a backend developer at a university, wants a small script that pulls her team's open vulnerability reports each morning. Her manager worries that the script's credential might see more than Grace herself is allowed to.

Claude Security, Anthropic's product for finding vulnerabilities in repositories, limits the credential to its owner. A user creates a personal access token in Claude Security settings, and that token can only see and change what the user can. If Grace cannot view a project, her token cannot either, and the same holds for making changes. Anthropic introduced these tokens alongside the Claude Security API, which can list and read projects and findings, in its October 21, 2026 release, a public beta for Claude Enterprise customers.